# Decision guide: pointing the Kotlin MCP client at a different server

The Kotlin chatbot from the Model Context Protocol (MCP) client tutorial takes the path of an MCP server as its argument and offers that server's tools to Claude. Work through these questions when switching servers.

**Which runtime does the server need?**

| Server language | Extension | Runtime to install |
|---|---|---|
| Java | `.jar` | java |
| Node.js | `.js` | npm |
| Python | `.py` | uv |

**Relative or absolute path?** A relative path such as `./server/build/libs/server.jar` is valid. If it does not work, double-check it and try the absolute form. Windows paths need forward slashes (`C:/projects/...`) or escaped backslashes (`C:\\projects\\...`).

**How much should the server be trusted?** Approach permissions and trust boundaries cautiously when tools are in use, and validate all external responses to prevent unexpected or unsafe use of data.

**Which error points where?** For `Connection closed`, examine the path and launch the server command directly to see if it starts. For `Tool execution failed`, confirm that the environment variables the tool requires are defined. For `ANTHROPIC_API_KEY is not set`, check the environment variables.

**Continue the session or leave it?** The `chatLoop()` function catches exceptions from `processQuery(message)`, which handles one query, so a line starting with `Error:` does not end the chat:

```kotlin
val message = readlnOrNull() ?: break
if (message.trim().lowercase() == "quit") break

try {
    val response = processQuery(message)
    println("\n$response")
} catch (e: Exception) {
    println("\nError: ${e.message}")
}
```

You can enter another query right away. To leave, type `quit` (case and surrounding spaces do not matter) or end the input.